**Worked example: a patient referral moving through FreshTrak Health**

FreshTrak Health is the platform behind the Mid-Ohio Farmacy program, run by Mid-Ohio Food Collective, Ohio's largest food bank. It ties clinics to FreshTrak, the Food Collective's software for pantries and food banks. This example follows one patient through the steps that Anthropic's case study describes. The Food Collective's team used Claude to build the integration behind steps 2 through 5.

1. **Screening.** A provider at a partner health system screens the patient for food insecurity and refers the patient to the Food Collective, with a link to the electronic health record.
2. **Transfer.** The integration carries the referral into FreshTrak.
3. **Enrollment.** The integration enrolls the patient. According to the case study, every neighbor (the Food Collective's word for a person it serves) who arrives through a physician's referral is enrolled in the food Farmacy before walking in.
4. **Visits.** Each Farmacy visit is recorded.
5. **Feedback.** The outcome is sent back to the patient's care team.

A case manager can add a wider view of the household in the same system. The tool for this is the self-sufficiency assessment, which the team built in a matter of weeks. It captures housing, income and health needs that go beyond the food visit.

The case study says that health plan partners can now answer two questions: whether a referral became a visit, and whether a visit became a healthier patient.

These referrals enter a platform with national volume. The case study reports that FreshTrak serves an average of 35,000 families a day across the country, more than 12.5 million household visits a year.